A print shop wants Claude to open customer files in a desktop layout program and export proofs, clicking and typing as a person would. The developer plans to compare Claude Opus 5.6, Claude Sonnet 5.6, Claude Fable 5.2 and Claude Mythos 5.2 on Claude Models on Google Cloud (Anthropic managed), starting from an example that declares `computer_20251124`.

Computer use is the right feature and the platform supports it, but the example's tool version would fail the whole comparison: all four models reject `computer_20251124` here. Claude Fable 5.2 and Claude Mythos 5.2 reject it everywhere except Amazon Bedrock.

The version to use instead is `computer_toolset_20260801`. Beyond these rejections, which tool versions the platform accepts is unconfirmed, so any other pairing of model and version should be tested before the shop relies on it.